**Letting the request choose where the cache marker goes (Go SDK)**

*Hi all, I'm new to prompt caching on the Claude API. The Go examples I've seen attach a cache setting to one particular block. My request changes shape as the chat grows, and I'd love not to hunt for the right block each time. Is there something automatic?*

There is. `anthropic.MessageNewParams`, the request struct in the Anthropic Go SDK, has its own top-level `CacheControl` field. When you set caching there, the cache marker is placed automatically on the last cacheable block of the request.

That gives you two ways to do it. You can set `CacheControl` on a specific block, such as the last `TextBlockParam` in `System`, when you want to pick the position yourself. Or you can use the top-level field and leave placement automatic.